Imagine running a Claude Platform `ant` command with `--profile other-ws` in a shell whose environment names a custom API host. With the latest `ant`, and no key or token piped to the command, the request doesn't go to that host. It goes to the `base_url` stored in the `other-ws` profile, or to `https://api.anthropic.com` when the profile has none. Adding `--base-url` overrides both of those. The setting being skipped is `ANTHROPIC_BASE_URL`, which, like `--base-url`, is normally a way to point the CLI at another API host.